**Declining a finding whose exploit does not work**

Sometimes the verifying agent in the Claude Security plugin for Claude Code shows that the existing code already defeats a reported exploit, for instance a sort parameter that only selects one of three constant column names in a parameterised query. The unit is then declined as not confirmed:

```json
"status": "declined",
"attempts": 1,
"confirmed": false
```

Any still-reachable path into other code reported alongside it is labelled `set_aside`. This is the `confirmed` field of `patches.json`; setting it to `true` is allowed and passes through to `patches.jsonl` without rendering anything.